A sales operations analyst sent a customer contract to legal, and it is still sitting there. Every morning she checks for news, debates whether another reminder is too soon, and then tells the account team that nothing has changed.

Claude Tag can chase the approval for her from Slack. It follows a contract with legal, a design review that has no comments, or a pull request waiting on a reviewer until the item closes. It nudges when the review stalls and posts when the state changes.

She writes a message to `@Claude` in the project channel saying how often to check, when to nudge, and what "done" includes, such as approved and not merely commented on. Pull request approvals carry one condition: they need the code connection, such as GitHub.